**First steps for offering EFS on Google Cloud or AWS**

*New to this. My approved company serves customers through Claude Models on Google Cloud (Anthropic managed), and I've been told to get Enterprise Frontier Safeguards going for them. What comes first?*

Two steps begin the setup for offering Enterprise Frontier Safeguards (EFS) to customers, in this order:

1. **Accept the terms.** An admin has to do this, through the Verification Portal that opens from the Claude Console.
2. **Contact your Anthropic account team.** Ask them for the setup steps that remain.

Claude Platform on AWS starts with the same two steps, although each platform has its own instructions for accepting the terms. Once you have the remaining steps, hold them until the team confirms that your organization can offer EFS to your customers.